Amazon S3 and Google Cloud Storage are the two providers for customer-owned storage in Enterprise Frontier Safeguards (EFS), Anthropic's beta Zero Data Retention offering. Each pairs with specific ways of using Claude:

| Bucket provider | Works with |
| --- | --- |
| Amazon S3 | Claude Platform, Claude Platform on AWS |
| Google Cloud Storage | Claude Platform, Claude Models on Google Cloud (Anthropic managed) |

Claude Platform, the Claude API set up in the Claude Console, is the only one listed in both rows.